Qodo Standards, the Claude marketplace plugin for optional Qodo rules discovery and standards administration workflows, carries the developer tier Verified. The marketplace explains what that tier means: "Verified plugins come from developers whose identity Anthropic has verified." The label on the Qodo Standards listing is therefore a statement about the identity of the plugin's developer.